Amara mentors new hires who learn the Model Context Protocol (MCP) by reading its specification. Her homemade onboarding notes say to find a request's fields nested inside the method definition, and a trainee reports seeing only a type name there. Amara has to decide whether to revise her notes, the team's running servers, or both.

The notes are what need revising. SEP-1319, an MCP proposal created on 2025-08-08 with status Final, defines request payloads as standalone named schemas. Its primary impact falls on developers who read the specification and on tools that parse it, not on existing compliant clients or servers.

Her revised notes tell trainees to follow the reference: `CallToolRequest` has `method: "tools/call"` and `params: CallToolRequestParams`, and the fields `name` and optional `arguments` are defined in `CallToolRequestParams`. They also point to the current MCP specification, since SEP-1319 is a historical record of the accepted design.